**Line by line: a request with an explicit compaction trigger**

The Python SDK request below turns on threshold compaction, the beta Claude Messages API feature that replaces older conversation content with a summary when input tokens reach a set count.

```python
client = anthropic.Anthropic()
messages = [{"role": "user", "content": "Help me plan a database migration"}]

response = client.beta.messages.create(
    betas=["compact-2026-01-12"],
    model="claude-opus-5-6",
    max_tokens=16000,
    messages=messages,
    context_management={
        "edits": [
            {
                "type": "compact_20260112",
                "trigger": {"type": "input_tokens", "value": 150000},
            }
        ]
    },
)
```

**`client.beta.messages.create` and `betas`.** The call goes through the beta namespace and names the beta `compact-2026-01-12`. The beta name has hyphens in its date, while the edit type `compact_20260112` has an underscore followed by eight digits.

**`max_tokens=16000`.** This limit also caps the summary. Claude Opus 5.6 writes long summaries, so 16,000 is the least to allow on that model; at `xhigh` or `max` effort, allow at least 64,000 and stream the response.

**`trigger`.** The object written here is identical to the default, so deleting it would not alter the threshold. Spelling it out shows where to adjust. A `value` of 80000 makes compaction happen sooner. A `value` of 40000 is not permitted, because the minimum is 50,000 tokens. The inner `type` has nothing to switch to, since `input_tokens` is the only trigger type supported.

**The absent `instructions` field.** Without it, the model's default summarization prompt is used. Adding a line such as `"instructions": "Focus on preserving code snippets, variable names, and technical decisions."` to the same edit would make that sentence the whole summarization prompt. The text substitutes for the default and is not appended to it, so anything the default asked for has to be requested again if you still want it.